**How can I tell whether my Helm-deployed MCP tunnel has connected to Anthropic?**

For a Claude Enterprise MCP tunnel deployed with Helm, list the gateway pods, then search the log of the `tunnel-client` container. These commands assume that the install lives in the `mcp-tunnel` namespace:

```bash
kubectl -n mcp-tunnel get pods -l app.kubernetes.io/component=gateway
kubectl -n mcp-tunnel logs -l app.kubernetes.io/component=gateway -c tunnel-client --prefix --tail=-1 |
  grep -E "relay authenticated|at capacity"
```

The phrase you want is `relay authenticated`. When it appears in the tunnel client's log, Anthropic has accepted the tunnel's connect token, which is the credential you stored for the install. The same `grep` also catches `at capacity`, a line that should be absent.